The two archive endpoints for vaults in Claude Managed Agents (beta) work at different scopes:

```
POST /v1/vaults/{id}/archive
POST /v1/vaults/{id}/credentials/{cred_id}/archive
```

The first archives an entire vault, which is the collection of credentials belonging to an end user, and cascades to every credential inside. The second archives just the credential identified by `cred_id`. In both cases the stored secret material is purged.